**Fields of `code_execution_result`**

`code_execution_result` is the object found in the `content` of a `code_execution_tool_result` block when a programmatic tool calling run completes on the Claude API. Programmatic tool calling lets Claude's code call your tools and needs `code_execution_20260120` or later. The object has `stdout`, holding what the code printed, plus `stderr`, `return_code` and a `content` array. This successful run returns code 0:

```json
{
  "type": "code_execution_result",
  "stdout": "Analysis complete. Top 5 customers identified from 847 total records.",
  "stderr": "",
  "return_code": 0,
  "content": []
}
```